**Surely editing a project's tags bumps `updated_at`?**

Not reliably. In the Claude Compliance API, a tag change might leave a project's `updated_at` as it was, so comparing timestamps can overlook the edit. The signal to follow is the `claude_project_tags_updated` activity in the Activity Feed.

That activity is sparse: it lists the IDs of the tag keys that changed and never includes a key's text or a value. Use it as a prompt to call Get project details, which returns the project's `tags` object. To turn a tag key ID into readable text, get the tag key by its ID with an Enterprise Admin API key that has the `read:project_tags` scope. Tags exist only for eligible Claude Enterprise organizations.